A local historian recorded a conversation with a retired shipyard welder and wants viewers to follow it with the sound off. Typing out the speech and timing each line by hand would take him the whole weekend.

Picsart Media Studio, a plugin listed in the Claude marketplace, can add captions to video. Its listing shows this example prompt under "Add Captions":

"Transcribe this interview and add captions that highlight each word as it's spoken."

The request covers two steps: producing the transcript from the interview, and adding captions in which each word is highlighted at the moment it is spoken. The historian can provide his clip and ask in those same terms. Because the listing says every result is an editable scene, he can refine the captioned version and render it again.